**Distributing an in-house local tool to Claude users**

Suppose a company has built a local integration with an internal tool and wants staff to use it with Claude, while also deciding which other local add-ons staff may install. Claude's Team and Enterprise plans support both goals through desktop extensions, the MCPB-packaged local MCP servers that run inside the Claude desktop app. The organization uploads its own extension, which members then install from the extension directory, and it can restrict the set of extensions that members are permitted to install.